**Attaching a PDF without encoding it by hand**

A `document` block with a `base64` source needs encoded bytes in its `data` field, yet nobody has to paste them on the command line. The `ant` CLI reads a local PDF and encodes it for the Claude Messages API when the structured `--message` value points to the file with an `@` reference.

```bash
ant messages create --model claude-opus-5-6 --max-tokens 1024 \
  --message '{role: user, content: [{type: document, source: {type: base64, media_type: application/pdf, data: "@./scan.pdf"}}, {type: text, text: "Extract the text from this scanned document."}]}'
```